The built-in Microsoft 365 connector in Claude Desktop does not turn on by itself, and it remains off until an administrator configures it. On a standard deployment, the way to enable it is to add the connector through MDM to the `managedMcpServers` key. That route opened on 2026-08-04, when version 1.25927.0 extended support for both `managedMcpServers` and `microsoftAuthBroker` from third-party deployments to standard ones.